Gating the model's request for a tool is one thing, and guarding the tool's code and credentials on disk or in a process is another. In a self-hosted Claude Managed Agents (beta) sandbox, code sharing the worker's host can access a custom tool directly, whatever was decided about the model's call. Only the first kind of control comes from a permission policy. So a custom tool set to `always_ask` or `auto` belongs in a process that is out of the sandbox's reach.